**Q: Does fast mode make every Claude model 2.5x quicker at no extra cost?**

Three parts of that need adjusting. First, fast mode on Claude Platform works with supported models, not with every model. Second, it comes at premium pricing, so the speed is paid for. Third, 2.5 times is an upper bound on one specific measure: fast mode delivers up to 2.5 times more output tokens per second.

That measure describes the rate at which the response is generated. Before you adopt it, confirm that your model is one of the supported ones and weigh the faster output against the higher price.